# How to Pace Zoom API Requests

Zoom API rate limits apply per account, not per app, according to the rate-limits reference in the Zoom plugin (a partner-built Claude plugin in Anthropic's knowledge-work-plugins repository). All users and all apps on the account share them, so one heavy app can affect the others, and upgrading the account raises the limits for everyone. The reference shows three pacing techniques.

**Step 1: Stop bursting.** Sending every request at once through `Promise.all` may hit the rate limit. Loop over the work and call `sleep(100)` between requests, which leaves a 100 ms gap.

**Step 2: Watch the headers.** Wrap calls in a function that reads four rate-limit headers from each response and pauses with `sleep(1000)` once fewer than 10% of requests remain:

```javascript
async function callAPIWithMonitoring(url, options) {
  const response = await fetch(url, options);

  const remaining = parseInt(response.headers.get('X-RateLimit-Remaining'));
  const limit = parseInt(response.headers.get('X-RateLimit-Limit'));
  const category = response.headers.get('X-RateLimit-Category');
  const type = response.headers.get('X-RateLimit-Type');

  console.log(`[${category}/${type}] ${remaining}/${limit} remaining`);

  // Proactive throttling
  if (remaining < limit * 0.1) {  // Less than 10% remaining
    console.warn('Approaching rate limit - throttling requests');
    await sleep(1000);  // Slow down
  }

  return response;
}
```

**Step 3: Queue high-volume work.** For high-volume applications the reference defines a JavaScript class, `RateLimitedQueue`, with the constructor `constructor(maxConcurrent = 10, minDelayMs = 100)`. No more than `maxConcurrent` requests run together, and when one finishes the queue waits `minDelayMs` before taking another. Each request is handed over as a function:

```javascript
const queue = new RateLimitedQueue(10, 100);  // 10 concurrent, 100ms min delay

const results = await Promise.all([
  queue.add(() => fetch('/api/users/1')),
  queue.add(() => fetch('/api/users/2')),
  queue.add(() => fetch('/api/users/3')),
  // ... more requests
]);
```

`Promise.all` appears here too, but it only collects results, while the queue controls how many requests are running.